The advisor tool in the Claude API (beta), which lets an executor model consult a stronger advisor model, comes with no conversation-level cap on calls. To enforce one, count advisor calls in your own client code and take the tool out of the `tools` array when the count reaches your ceiling. Existing `advisor_tool_result` blocks can remain in the message history. One exception applies: if the history also includes thinking blocks, the request can get a 400 error unless `thinking.block_binding.prefix_mismatch_behavior` is set to `"drop_block"`.